A warehouse inventory agent built on the Claude API has tidy logs showing how long each request took. Its developer still cannot explain why answering "what should we reorder?" feels so slow.

Logs do not show structure. The only way to learn the structural facts is to read the request-building code and the agent loop, the code that alternates model calls with tool calls until the task ends. Reading is unbilled, and it should answer four questions:

- What does each call send, and is it cached with prompt caching?
- How many calls does a task make, and what happens between them?
- What does the model write, thinking included?
- What does the user see in the meantime?

If the developer finds that independent read-only stock lookups run one after another between calls, for example, running them concurrently becomes a candidate to measure.